A project that runs on an Opus model and needs reasoning ahead of the answer has seven choices on Claude Platform. Four are Opus 4 versions: `claude-opus-4-5-20251101`, `claude-opus-4-6`, `claude-opus-4-7`, and `claude-opus-4-8`. Three are Opus 5 versions: `claude-opus-5`, `claude-opus-5-5`, and `claude-opus-5-6`. Each of them supports thinking, the feature in which Claude works through a problem before it replies.